**Retries for organization webhook deliveries**

Retries in organization webhooks, the Claude API beta feature that sends events about your organization to a registered URL, cover only a short window. After a failed delivery, meaning no `2xx` response within 5 seconds, Anthropic tries again a few times over the next few minutes. When all of those attempts fail, the event is dropped. As a result, an endpoint that is down even briefly can lose events.